Design notes for a tour-bus operator's PHP booking desk list the Claude request fields as `max_tokens` and `output_config`. The developer implementing them asks whether the PHP call spells those fields the same way.

It does not. The Claude PHP SDK exposes them as camelCase named arguments of `$client->messages->create()`: `max_tokens` becomes `maxTokens:` and `output_config` becomes `outputConfig:`. The second argument configures structured outputs, which make the reply follow a JSON schema. Messages are written differently, as plain arrays with `'role'` and `'content'` keys.

```php
use Anthropic\Messages\OutputConfig;
use Anthropic\Messages\JSONOutputFormat;

$message = $client->messages->create(
    maxTokens: 1024,
    messages: [
        ['role' => 'user', 'content' => 'Extract the destination: our choir needs a coach to Salzburg.'],
    ],
    model: 'claude-opus-5-6',
    outputConfig: OutputConfig::with(format: JSONOutputFormat::with(schema: [
        'type' => 'object',
        'properties' => ['destination' => ['type' => 'string']],
        'required' => ['destination'],
        'additionalProperties' => false,
    ])),
);
```

Here `$client` comes from `new Client()`, and the model is Claude Opus 5.6.